# Troubleshooting Claude Tag channels managed through the API

These entries apply to the Claude Tag API, a beta for organizations on a Claude Enterprise plan, which sets up Slack channels for Claude and changes their settings.

**Setup succeeded, yet Claude isn't in the channel.** `POST /v1/organizations/claude_tag/slack_channels` doesn't add Claude to the channel in Slack. Ask someone in the channel to add it. With a private channel the order matters: Claude has to be added in Slack before the setup request.

**The workspace ID in the browser starts with `E`.** Slack's browser address, such as `https://app.slack.com/client/T01ABCD2EFG/C05HJKL6MNP`, shows the workspace ID and then the channel ID. If the first one starts with `E`, open Slack at the workspace's own URL to find the `T` ID.

**Claude is off even in approved channels.** Check which switch was turned off. The one at the top of Claude Tag settings disables Claude in approved channels too. To restrict Claude to approved channels, an Owner instead uses the switch at the top of the **General** tab on the **Slack** page, and the approval system sets `enabled` to `true` per channel.

**Claude is still on in an unapproved channel.** Workspaces and channels with their own setting stay on until an Owner resets them. One-to-one DMs, channels with guests, and shared channels need further steps.

**It's unclear why a value applies.** Channels also receive settings from their workspace and the **Slack** page. With the channel's `slch_` ID in `CHANNEL_ID`, request the combined view:

```bash
curl \
  "https://api.anthropic.com/v1/organizations/claude_tag/slack_channels/$CHANNEL_ID?include_inherited=true" \
  -H "x-api-key: $ANTHROPIC_API_KEY" \
  -H "anthropic-version: 2026-10-21" \
  -H "anthropic-beta: experimental-claude-tag-2026-10-21"
```

`settings` lists the effective values, and `sources` gives the origin of each.